**`server/discover` errors and their effect on Claude file transfers**

Errors on `server/discover`, the request where an MCP server advertises the experimental `io.modelcontextprotocol/files` extension, fall into two groups. Error `-32022`, sent to accounts that don't have MCP revision 2026-07-28, and a `401` for a missing or expired token don't stop file transfers for other accounts. Any other error, such as `-32601`, from any instance of the server has a wider effect. Claude can stop using the extension with that server, even for other accounts, for about a day after the last error.